Victor uses Claude Code in a script that triages bug reports. He asks for JSON in the prompt and then patches up the reply with regular expressions before loading it into a tracker.

The CLI flag `--json-schema` replaces that cleanup. He supplies a JSON Schema, and once the agent has completed its workflow, Claude Code returns validated JSON that matches it. The flag works in print mode (`-p`) only:

```bash
claude -p --json-schema '{"type":"object","properties":{...}}' "query"
```

The `{...}` stands for his own property definitions. Two behaviors affect his script. An invalid schema makes Claude Code exit with an error. And the `format` keyword is accepted merely as an annotation, with no client-side validation, so Victor should check any field that depends on `format` in his own code.